**Proxies and root certificates for Claude Science on managed PCs**

An IT administrator preparing managed Windows PCs behind a company proxy usually had nothing to configure in the Claude Science desktop app. The app uses whatever proxy Windows proxy settings specify, and a corporate root certificate is trusted when it has been installed computer-wide. This holds for most managed PCs rather than every one. The standalone app is now closed and Claude Science has moved into Claude, with app access ending December 16, 2026 (Enterprise: January 8, 2027).